**I'm fairly new to building with Claude. I saw a Code with Claude session listed as "The Thinking Lever". What is the "lever" actually supposed to let me decide?**

The decision is how much Claude should reason for a given task. According to the description of the Code with Claude session "The Thinking Lever", two things put that choice in developers' hands: adaptive thinking and effort controls. The description calls this a new decision for developers, and it frames the question per task: for the particular job in front of you, how much reasoning should Claude do? In the description's own words, "Adaptive thinking and effort controls give developers a new decision: how much should Claude reason for a given task?"